Effort is the parameter that controls how deeply Claude Fable 5.2 thinks, and lowering it is how to limit token spend on that model. Turning thinking off is no longer an option, since adaptive thinking stays on for every request. Sending this setting gets a 400 error whatever the effort level:

```text
thinking: {type: "disabled"}
```

Claude Opus 5 allows the same setting at `high` effort or lower. Delete the field from any request being moved to `claude-fable-5-2`.